**Q: I searched my OpenTelemetry traces for `anthropic.beta.sessions.events.send` and found nothing, even though my Java code calls the beta client. What name should I search for?**

Search for `anthropic.sessions.events.send`. A span for a Claude API request takes the name of the request's API method: `anthropic.` followed by the method's path in the API reference, with dots instead of slashes and without `beta`.

The call `client.beta.sessions.events.send()` sends session events, and its spans have that name. The same holds for its forms in these Anthropic SDK languages:

```
Java:    client.beta().sessions().events().send()
C#, Go:  client.Beta.Sessions.Events.Send()
PHP:     $client->beta->sessions->events->send()
Ruby:    client.beta.sessions.events.send_()
```

Each of these calls produces spans named `anthropic.sessions.events.send`.